**I came across `keep-coding-instructions` in a Claude Code file and have no idea where it belongs. Where does it go, and when did it show up?**

It belongs to output styles. Claude Code 2.0.37 added `keep-coding-instructions` as an option in the frontmatter of an output style, meaning the block of metadata at the top of the style's file. The changelog lists one other change for 2.0.37, and it concerns hooks: matcher values were added for Notification hook events. Those two entries, one labeled "Output Styles" and one labeled "Hooks", make up the notes for that release.